**Q: I've got a four-part ad coming out of QuickDesign and the resolution is going to be too low. I assume I upscale each segment separately and then stitch them together?**

The order is the reverse. The QuickDesign CLI skill, shipped in the `quickdesign` plugin of the claude-plugins-community repository, treats upscaling as a post-pipeline step that runs after concatenation. You join the segments into one file first, and if that final video is too low-resolution, Claude applies Topaz video upscale to it. The instructions for this step live in the model card `models/topaz-video-upscale.md`, which the skill's decision tree lists under post-processing alongside the subtitle reference.